To know that the Zoom Video SDK has started correctly on Windows, a program compares the result of initialization with `ZoomVideoSDKErrors_Success`. The session join example in the partner-built Zoom plugin reaches that check in three moves: obtain the SDK object, describe its settings in a `ZoomVideoSDKInitParams` struct named `params`, and call `initialize`.

```cpp
ZoomVideoSDKErrors err = g_sdk->initialize(params);
if (err != ZoomVideoSDKErrors_Success) {
    std::cerr << "SDK initialize failed: " << err << std::endl;
    return false;
}
```

Here `g_sdk` is an `IZoomVideoSDK*`, and the function that produced it is `CreateZoomVideoSDKObj()`.